**Delete Skill on Claude Platform on AWS**

On Claude Platform on AWS, the beta Delete Skill endpoint is reached at `aws-external-anthropic.$AWS_REGION.api.aws`. The curl example signs the request with SigV4 through `--aws-sigv4`, supplies the AWS access key and secret with `--user`, and adds two headers: `x-amz-security-token` for the session token and `anthropic-workspace-id` for the workspace.

```bash
curl https://aws-external-anthropic.$AWS_REGION.api.aws/v1/skills/$SKILL_ID \
    -X DELETE \
    -H 'anthropic-version: 2026-10-21' \
    --aws-sigv4 "aws:amz:$AWS_REGION:aws-external-anthropic" \
    --user "$AWS_ACCESS_KEY_ID:$AWS_SECRET_ACCESS_KEY" \
    -H "x-amz-security-token: $AWS_SESSION_TOKEN" \
    -H "anthropic-workspace-id: $ANTHROPIC_AWS_WORKSPACE_ID"
```